Claude Fable 5.1, at launch, charged per million tokens $10 USD for input, $50 for output, $12.50 for a 5-minute prompt cache write, $20 for a 1-hour write and $0.25 for a cache read. The read rate is 0.025x the input price; cache read prices differ by model. On this model, keep-alive requests (`max_tokens: 0` calls that re-read the cached prefix) therefore cost less than the 1-hour write premium in Anthropic's measurements. Sessions with 45-minute pauses were the exception.